**Q: Quick one: can the Compliance API tell me if telemetry export is set up for Office agents, and if voice mode is on?**

Yes to both. Call `GET /v1/compliance/organizations/{organization_id}/settings` in the Claude Compliance API, passing the organization's UUID as `organization_id`, and read two boolean entries in `settings`. `office_agents_otlp_export_configured` reports whether an OpenTelemetry endpoint is set for Office agents monitoring. Being a boolean, its value tells you that an endpoint is set, not what the address is. `voice_mode_enabled` reports whether the organization's setting for voice mode is on. The organization has to belong to your API key's organization hierarchy; an unknown organization or one outside the hierarchy returns 404.